**Why does cma-dispatcher want `patch` on SandboxClaims? Creating and deleting them seems like enough.**

It patches the session handle for the `anthropic.com/last-active` annotation. The session handle is the object that cma-dispatcher tracks a session by: the SandboxClaim on the claim path (`-claim-mode sandbox_claim`) and the Sandbox on the direct path (`-claim-mode direct`). Whichever path you run, that object needs the `patch` verb.

The annotation feeds retention. With `-retention-days N`, the sweep deletes a suspended claim whose `anthropic.com/last-active` value is older than N days, while a claim without a parsable annotation is never counted as old. A handoff that resumes a suspended sandbox stamps the annotation first.